Intelligent case handling, servicing automation, and decision support are three areas of bank operations where agents powered by Claude are put to use. The product that places those agents directly inside a bank's operations is UST FinX, from the digital transformation company UST. The customer story about UST on claude.com presents FinX as the banking example of Claude built into client systems.